**Worked example: quoting a variant of an earlier part**

An estimator using Anthropic's Claude for Manufacturing plugin asks the `rfq-to-quote` skill to quote a bracket resembling one that the plant has built before, and the earlier part's Autodesk Fusion model is available.

At step 7, the design step, the line takes path B, which adapts a prior part's model. The skill has Claude load `../design-space-explore/reference/adapt-prior-model.md` for this path. Under that file the prior model is opened, the changes are applied, and the result is saved as new. The original is never overwritten, so if the estimator asks to update it in place, the instruction is to decline in one line.

The estimator confirms the adapted model at Gate 3, one of four approval gates. Claude is to consult `../../shared/approval-gates.md` at each gate, for what a yes covers and how to say where the chain stopped. If the customer later sends a new drawing revision, the earlier Gate 3 yes covers only the previous revision, and step 7 re-runs for the lines affected.

Once the quote is drafted, the chain produces the Sales command-center page, which shows commercial performance for the period and carries the intake record and the quote by reference. `../../shared/command-center.md` explains that page and why it is never a write to a system.

Responsibility for measuring the chain rests with two member skills. `customer-inquiry-intake` and `quote-build` share the quote turnaround metric, and the wait for customer answers is usually the longest single stretch of that turnaround. `quote-build` owns both hit rate and the unbid book.